**Annotated request: fetching one local session and interpreting the result**

A support tool has a stored session ID and needs the current metadata. The Compliance API, for Claude Enterprise organizations, serves it to keys with the `read:compliance_user_data` scope:

```bash
curl --fail-with-body -sS \
  "https://api.anthropic.com/v1/compliance/apps/sessions/local/clls_01HxKpLmNoPqRsTuVwXyZaBc" \
  -H "x-api-key: $ANTHROPIC_COMPLIANCE_ACCESS_KEY" \
  -H "anthropic-version: 2026-10-21"
```

**On success**, the body is the object that the list endpoint returns for this local session (a session run on a user's machine), unwrapped and without transcript content. `created_at` is not always when the user began. For a session already running when capture started for the organization, it is the first captured call. Sessions that ended before capture started are never listed. Finding the session also does not guarantee complete content, as some messages can be marked unavailable, for instance when Anthropic's data-handling policies withhold them.

**On 400 Bad Request**, the ID is malformed.

**On 404 Not Found**, four situations look identical:

- the key cannot read the session's organization, including one under another parent organization;
- no such session exists;
- zero data retention is in effect for it;
- all of its calls have aged past retention.

Since the response does not say which, the retention rules help judge whether expiry is plausible. Content is stored 6 years from capture by default. A finite custom conversation retention period, set by the organization that ran the session on claude.ai's Data and privacy page under **Organization settings**, overrides that whether shorter or longer. It must be set for chats or all data, not projects or artifacts. Organizations with HIPAA readiness enabled store content for 30 days instead of 6 years, or for their custom period if shorter.